# How to make a first call to Get Skill Usage

Get Skill Usage is the Claude API analytics endpoint that reports how much each skill is used in an organization. It returns per-skill metrics sorted by skill name.

**1. Check eligibility.** The organization must be on a Claude Enterprise plan, and the API key must carry the `read:analytics` scope.

**2. Put the key in an environment variable.** The command below reads it from `ANTHROPIC_API_KEY`.

**3. Send a GET request.** The smallest call needs two headers and no query parameters:

```bash
curl https://api.anthropic.com/v1/organizations/analytics/skills \
    -H 'anthropic-version: 2026-10-21' \
    -H "Authorization: Bearer $ANTHROPIC_API_KEY"
```

The first header sets `anthropic-version` to `2026-10-21`. The second passes the key as a bearer token in `Authorization`, and it is wrapped in double quotes so that the shell substitutes the variable.

**4. Read the response.** A 200 response is a JSON object with two fields at the top level. `data` is an array whose entries are per-skill usage rows. `next_page` is an opaque cursor, meaning a string that identifies the following page and is not meant to be parsed.

**5. Check for more results.** When `next_page` holds a string, further rows exist. When it is null, the current page is the last one.

To ask about a particular day, add the optional `date` query parameter as a UTC date in YYYY-MM-DD format, no earlier than 2026-01-01. Data typically arrives with a 1-day lag and may be revised by a few percent over the following days.